# Pull request: switch the recipe app's Claude calls to App Attest

**Summary.** Our Swift app calls Claude Sonnet 5 through Claude for Foundation Models, the beta package that plugs Claude into Apple's Foundation Models framework (iOS, macOS, visionOS and watchOS 27 betas, Xcode 27 beta). This change replaces the development key with App Attest, Apple's service for proving that an installation is a genuine build.

**Why.** A key inside a shipped app can be extracted by anyone, so `.apiKey` can't go to release. With `.appAttest` the binary holds no key and we run no back end or proxy. Anthropic issues each verified device a short-lived access token, and usage is billed to our workspace. The mode is available only for requests sent to `api.anthropic.com`, so `baseURL` stays at its default.

**Setup already done, in order**

1. Added the **App Attest** capability to the target under **Signing & Capabilities** in Xcode.
2. Clicked **Create app integration** at `platform.claude.com/keys/app-integrations` and entered a name, workspace, Team ID and bundle ID.
3. Copied the `clid_...` client ID from the integration's **Overview** tab.

**The change**

```swift
// Device runs
ClaudeLanguageModel(name: .sonnet5, auth: .appAttest(clientID: "clid_..."))

// Simulator iteration only
ClaudeLanguageModel(name: .sonnet5, auth: .apiKey("YOUR_API_KEY"))
```

**What reviewers won't find.** The diff has no attestation or refresh logic. The first time the app uses Claude on a device, the package gets a challenge from Anthropic, attests the device with `DCAppAttestService`, and trades the verified attestation for a token. It requests replacements as tokens expire.

**How to test.** Use a physical device. The Simulator can't perform App Attest, and neither can hardware that lacks a Secure Enclave.